**I'd like to work in my terminal as usual but also be able to pick the same session up on my phone. Do I need server mode for that?**

You don't. Start a normal interactive Claude Code session with Remote Control enabled by using the `--remote-control` flag, or its short form `--rc`:

```bash
claude --remote-control
```

You can type messages locally while that session is also available remotely. A session name is optional and goes right after the flag:

```bash
claude --remote-control "My Project"
```

Mind the two dashes, since `claude remote-control` without them starts server mode, which waits for remote connections. If you lack an eligible claude.ai login, `claude --remote-control` opens the interactive session with Remote Control off.